**Claude Academy's example prompt for customer personas**

Claude Academy's example prompt for building customer personas with Claude begins by saying that feedback from several sources has been uploaded, and asks Claude to work out the customer types from actual behavior and problems. It then requests an interactive artifact, professionally and elegantly designed because it will be shared, where each persona's journey, goals, frustrations and actual customer quotes can be explored. The prompt closes with a process instruction: "Take time to analyze thoroughly, outline carefully, and validate your work."